**Will an unsupported subagent model block `system.message`?**

*My primary agent in Claude Managed Agents runs Claude Opus 4.8, but a subagent runs Claude Sonnet 5, which I know lacks mid-session system messages. Do I have to upgrade the subagent first?*

No upgrade is needed for this. A `system.message` event, which appends system-level context mid-session, lands on the primary thread only. For that reason only the agent's primary model is checked, and subagent models are not considered. Claude Opus 4.8 supports the event, so your setup passes the model check.

Reversing the roles would fail. With Claude Sonnet 5 as the primary model, the event is rejected with a `model_does_not_support_mid_conversation_system` validation error, whatever the subagents run.